The Python SDK method `client.beta.compliance.review.cases.list` polls Anthropic's Safety Cases API, a beta part of the Compliance API. On Claude Platform, `ANTHROPIC_ADMIN_KEY` holds a Console Admin API key created while the API was available to your organization.

```python
import os
import anthropic

client = anthropic.Anthropic(api_key=os.environ["ANTHROPIC_ADMIN_KEY"])

cases = client.beta.compliance.review.cases.list(
    updated_at_gte="2026-11-23T18:15:34Z",
    order_by="updated_at",
    order="asc",
    limit=100,
)

for case in cases:
    print(case.id, case.status.type, case.updated_at)
```

The `for` loop fetches additional pages as needed. As a result, `limit=100` caps each page and not the total number of Safety Cases printed.